Omar's plugin is used across several repositories, and he'd like each project to opt out of a stricter check through a settings file rather than a loose marker file.

The hook-development skill in the plugin-dev plugin shows a configuration-based activation pattern for Claude Code hooks, the scripts that run on Claude Code events:

```bash
#!/bin/bash
# Check configuration for activation
CONFIG_FILE="$CLAUDE_PROJECT_DIR/.claude/plugin-config.json"

if [ -f "$CONFIG_FILE" ]; then
  enabled=$(jq -r '.strictMode // false' "$CONFIG_FILE")
  if [ "$enabled" != "true" ]; then
    exit 0  # Not enabled, skip
  fi
fi

# Enabled, run hook logic
input=$(cat)
# ... hook logic ...
```

If the config file exists, `jq` reads `strictMode`, falling back to `false`, and any value other than "true" makes the script exit with `0` and skip. Otherwise the hook logic runs. Because the check sits inside the file test, a project with no `plugin-config.json` also runs the logic.